# Decision guide: when the Tessaro lesson applies in Deal Desk

In Deal Desk, a multi-agent M&A research app built on the Claude Managed Agents API as workshop sample code, the coordinator agent reads lessons from earlier deals out of a memory store. The anthropics/cwc-workshops repository on GitHub supplies seed entries for that store. The entry at `production-ready-agent/seed/memories/tessaro.md` covers Tessaro Controls, a fictitious company whose acquisition is marked as closed in 2024, and it ends with this lesson:

```
Lesson: when management retention is contractually locked AND channel overlap is
provable in diligence, lean PURSUE even at top-of-range multiple.
```

A multiple is a price expressed as a ratio to earnings; the Tessaro deal was recorded at 8.9x EV/EBITDA (enterprise value to EBITDA). Applying the lesson to a new target takes two questions.

1. Is management retention locked by contract?
2. Can channel overlap be proven in diligence, before the deal closes?

| Retention contractually locked | Overlap provable in diligence | What the Tessaro lesson says |
|---|---|---|
| Yes | Yes | Lean PURSUE, even at a top-of-range multiple |
| Yes | No | The lesson does not apply |
| No | Yes | The lesson does not apply |
| No | No | The lesson does not apply |

Only the first row triggers the recommendation, since both conditions must hold together. For the other three rows, this entry gives no verdict in either direction. Its wording is also "lean PURSUE", which tilts the recommendation without settling it.

The evidence behind the rule is the fictional deal's own outcome. According to the memory entry, Tessaro's founder stayed 18 months, channel overlap with the platform proved real, and cross-sell hit 140% of plan in year one. These figures are invented for the workshop, as are all companies and financials in Deal Desk.